**In our pipeline, Claude's answer feeds a database insert. One run gives a number, the next gives a string for the same field. Is better prompting my only option?**

No, this is the situation that structured outputs on the Claude API are built for. When code parses Claude's answer, a single missing field can break the step that follows. Structured outputs make Claude's responses follow a schema that you specify. They are the right tool when careful prompting still leaves you with invalid JSON, missing fields, inconsistent types like yours, or other schema violations. For the response format, use the JSON outputs feature: send your schema in `output_config.format` with `type: "json_schema"`. A response might still fail to match in rare cases, and on models later than Claude 5.5 a stop reason can tell you when.